On a test laptop at a biotech startup, Hannah tries to switch on a Claude Desktop setting. She writes it into the local configuration file and nothing changes. She pushes it through the device management profile, then returns it from the company's settings server, with the same result each time.

The explanation is a label in the key's entry in the configuration reference for Claude Desktop on third-party (3P) deployments. A key labeled "Admin Console only" can be set by the Enterprise Admin Console alone. Claude Desktop ignores it in an MDM profile, in the local configuration file and in the response of a bootstrap server, which is the HTTPS endpoint that delivers per-user configuration. All three of Hannah's attempts were routes that the app disregards for such a key.

She removes it from those places and asks the colleague who manages the organization's Enterprise Admin Console to set it.